**Silent tools and crashing tools still send text**

A cache-clearing tool may return an empty string, and a deploy tool may throw an exception. Both calls still get a text answer from the Python reference client for Claude Managed Agents async tools. Empty output becomes "(no output)". An exception becomes a line with the tool's name and the error, flagged as a failure, and the agent reads that line. The answer travels in a `user.custom_tool_result` event. Here `run_custom_tool` is your own code.

```python
try:
    text, is_error = run_custom_tool(call) or "(no output)", False
except Exception as error:
    text, is_error = f"{call.name} failed: {error}", True
reply = {"type": "user.custom_tool_result", "custom_tool_use_id": call.id,
         "content": [{"type": "text", "text": text}], "is_error": is_error}
```